**Wiring up Send and Stop buttons for an agent chat UI**

*I'm building a chat window on top of Claude Managed Agents, with a Send button and a Stop button for long runs. Which API calls belong behind them?*

Both buttons post an event to the session at `POST /v1/sessions/{id}/events`, and they differ in the event's `type`. Send maps to `user.message`, the event that passes a user message to the session. Stop maps to `user.interrupt`, the event for interrupting the agent while it is running.

If your server is written in Python, each handler calls `client.beta.sessions.events.send(session.id, events=[...])` with the matching event object in the list.